Freelancers use an invoicing assistant whose line-item tool is a strict tool. One stream finishes with that call's content block still open and its input cut short, and the developer reaches for the error reply that serves the app's other tools.

That reply is the `INVALID_JSON` pattern for fine-grained tool streaming on the Claude API: unparseable input goes back wrapped under an `INVALID_JSON` key in a `tool_result` with `is_error` set to `true`. It does not apply to a strict tool call whose block stays open. The next request simply omits that call, and the open block is not sent back.

Strict tool input can arrive in larger parts or all at once at the end of the call, even with `eager_input_streaming` on. The assistant should run the tool only when the stop reason is `tool_use`.